**Optional headers when retrieving a skill**

A request that fetches one skill from the Claude API can carry a version header, a workspace ID header, both, or neither, since both are optional strings. The endpoint in question is Get Skill (`GET /v1/skills/{skill_id}`). The version header is named `anthropic-version`, and the workspace header is named `anthropic-workspace-id`. The Claude Platform on AWS example for Get Skill sends both of them.